Half-finished study guides keep reaching teachers on a course-authoring platform, because the backend publishes as soon as the agent ends a turn. The backend drives a Claude Managed Agents (beta) session with dynamic workflows, where the agent hands many-piece jobs to workflow runs. A paused run is still open, yet it doesn't keep the session `running`, so an idle event alone proves nothing.

Count the work as done only when both conditions hold on a `session.status_idle` event: no run is open, and the stop reason is `end_turn`. In Python, with `open_runs` holding the IDs seen in `workflow_run.created` and not yet in `workflow_run.status_ended`:

```python
case "session.status_idle":
    if not open_runs and event.stop_reason.type == "end_turn":
        break
```

An `end_turn` idle with a run still open leaves the loop reading. An idle caused by your own interrupt doesn't count if a run ended since the last idle that counted.